**One bulk email, sent once**

A custom tool that sends a large batch of emails takes minutes, so the application answers the call as running and supplies the outcome later. Occasionally Claude passes over that late result and invokes the tool a second time. Running it anew would change something. The application can instead hand back the job in progress, or the result saved from the finished run. For async tools on the Claude API, this is what making a repeat call safe means, and costly tools need it as well.